The standard onboarding flow for Enterprise Frontier Safeguards (EFS) on Claude Platform opens with three steps. First, the platform checks that its customer is eligible. Second, it creates the customer's user profile and marks it as eligible. Third, it waits for Anthropic's approval. There is one exception: a platform that Anthropic has told that its customers apply directly replaces these three steps with the flow for a customer who applies to Anthropic, and it needs neither the eligibility list nor the matching script.